**Can a company that builds on Claude give its own customers zero data retention?**

Yes, for eligible customers, and as a beta. On December 17, 2026, Anthropic announced in the Claude changelog that companies building products on Claude could offer their eligible customers zero data retention (ZDR) with Enterprise Frontier Safeguards (EFS). The option became available in beta on the day of the announcement. Two parties are involved: the company whose product runs on Claude makes the offer, and that company's customers receive it. The changelog's wording limits the offer to customers who are eligible, so it was not announced as something every customer of such a product gets.